# How to Lay Out a Plugin After the `engineering-workflow` Template

These steps follow the example templates of the create-cowork-plugin skill, found in the cowork-plugin-management plugin of Anthropic's knowledge-work-plugins repository. The model is `engineering-workflow`, the full-featured sample, which uses skills, agents, hooks and MCP integration with tool-agnostic connectors.

**1. Create the base.** All three of the skill's example plugins share it: a manifest at `.claude-plugin/plugin.json`, one folder per skill in the form `skills/<skill-name>/SKILL.md`, and a `README.md` at the root.

**2. Write the manifest.** Every example has `name`, `version`, `description` and an `author` object containing `name`. The full-featured example adds a `keywords` array:

```json
{
  "name": "engineering-workflow",
  "version": "0.1.0",
  "description": "Streamline engineering workflows: standup prep, ticket management, and code quality",
  "author": {
    "name": "User"
  },
  "keywords": ["engineering", "workflow", "tickets", "standup"]
}
```

**3. Add the skills.** The sample has `team-processes`, `standup-prep` and `create-ticket`. The first of these includes `references/workflow-guide.md` beside its `SKILL.md`.

**4. Add the agent and hooks.** The agent is defined in `agents/ticket-analyzer.md`, and the hooks are defined in `hooks/hooks.json`.

**5. Add the service files.** Both `.mcp.json` and `CONNECTORS.md` sit at the plugin root. For the shape of `.mcp.json`, the standard template, `code-quality`, shows a connection to GitHub. An `mcpServers` object holds a `github` entry with a type and a URL:

```json
{
  "mcpServers": {
    "github": {
      "type": "http",
      "url": "https://api.githubcopilot.com/mcp/"
    }
  }
}
```